A first sign-in from Claude is what creates the account needed to set up one-to-one interviews run by Qode's AI interviewer. An account is required to use the tool, and the only interviews that the tool reads or changes are the user's own. Both the account and the plugin carry the name Tracy AI Interviewer.